**Lab exercise: measure how much of each reply was previewed (Python SDK)**

How closely does a live preview track the final reply? This exercise uses the Python SDK with Claude Managed Agents (beta, header `managed-agents-2026-04-01`). It compares text from `event_delta` events, the incremental previews, with the buffered `agent.message`, the complete reply. It assumes an existing `client` and `session`.

```python
seen: dict[str, int] = {}

with client.beta.sessions.events.stream(
    session.id, event_deltas=["agent.message"]
) as stream:
    client.beta.sessions.events.send(
        session.id,
        events=[{
            "type": "user.message",
            "content": [{"type": "text", "text": "Summarize the test suite."}],
        }],
    )
    for event in stream:
        match event.type:
            case "event_delta":
                seen[event.event_id] = seen.get(event.event_id, 0) + len(
                    event.delta.content.text
                )
            case "agent.message":
                final = "".join(
                    block.text for block in event.content if block.type == "text"
                )
                print(event.id, seen.pop(event.id, 0), len(final))
            case "session.status_idle":
                break
```

Interpret what you observe as follows.

**The previewed count is lower than the final length.** The server might shed deltas under load. What arrived is a contiguous prefix, nothing further comes for that event, and `final` is still complete. This is why accumulated text must never serve as the output.

**The count is zero after moving the `send` call ahead of the stream.** If the model request started before the connection opened, that in-flight event gets no deltas. Only an open, opted-in connection receives them, on session-level and session thread streams alike.

**No deltas describe the agent's tool activity.** Tool use, tool results and MCP results are never previewed. Deltas carry assistant text for the thread that the connection reads, which on the session-level stream is the primary thread.